**Q: I ran `helm uninstall` on our MCP Tunnels release, so the credentials are gone too, right?**

No, they are still in the cluster. In MCP Tunnels (private beta), the credentials Secret is created by the setup Job rather than by Helm, so it survives the uninstall. Stopping the deployment and removing credentials are separate teardown steps, with archiving the tunnel through the Tunnels API in between.

For Helm:

```shell
helm uninstall mcp-tunnel -n mcp-tunnel
# archive the tunnel, then:
kubectl delete secret mcp-tunnel -n mcp-tunnel
```

Docker Compose has the same split. One command stops the containers, and another deletes the directory that holds the tunnel token, certificates and keys:

```shell
docker compose down
# archive the tunnel, then:
sudo rm -rf tunnel-data
```

Read the tunnel ID before deleting either one, because the archive request needs it.